The web-artifacts-builder skill from Anthropic exposes scripts for two jobs. The first helps Claude efficiently set up a basic React repo. The second bundles everything into a single file using Parcel once editing is done, which meets the requirement that a frontend artifact (interactive content shown beside the chat in claude.ai) be a single HTML file. Anthropic's November 12, 2025 article calls this one of the core benefits of skills: scripts for boilerplate actions let Claude minimize token usage while increasing reliability and performance.